**Q: Debugging a WebFetch log from the TypeScript Agent SDK. What do `slug`, `ver` and `seeded` mean, and why is `ver` missing sometimes?**

Those three fields belong to `artifactRead`, the optional object on `WebFetchOutput` in which Claude Code records that Claude fetched an artifact the session can publish to.

* `slug` names the artifact.
* `ver` is the version that the read put on record. It is absent when the read recorded none.
* `seeded: false` marks a read whose full source didn't reach Claude. This field requires Agent SDK v0.3.239 or later.

The type allows `seeded` to be only `false` or absent, never `true`. Your code doesn't need to act on any of these values.

```typescript
type ArtifactRead = {
  slug: string;
  ver?: string;
  seeded?: false;
};
```